**The Claude GitHub App as a limit on cloud sessions**

The Claude GitHub App can be limited to approved repositories, and doing so controls what Claude Code cloud sessions can clone and push. Anthropic's enterprise guide to securing coding agents (November 23, 2026) recommends this step because cloud sessions have no full lock on what they can read. Their baseline is the same set of Read deny rules for sensitive paths that local sessions use. One gap stays open even with the app restricted: developers can still upload a local repository from the terminal.